**Reply to a product lead: offering EFS to our customers on Google Cloud**

You asked how we would make Enterprise Frontier Safeguards (EFS) available to the customers of our product, and whether the usual setup for Google Cloud's Agent Platform is enough. EFS is in beta and keeps encrypted copies of covered prompts and responses in Cloud Storage buckets.

The usual setup is the wrong path for this goal. A company that offers EFS to its own customers follows a separate procedure, the Google Cloud setup steps for platforms. The standard Agent Platform setup is the one to use when EFS is for our own use.

If we also want EFS for ourselves, here is how that path begins. Access and the setup guide both come from our Anthropic account team, and a company lacking an account team contacts the Anthropic sales team. The first thing to tell them is whether any Claude model in our projects has data retention or data sharing switched on, so someone should check the projects before we write.

On your question about models: the supported models and the enrollment steps for EFS on Agent Platform are published in Google's EFS documentation.

Two restrictions on Agent Platform apply to any adopter and belong in the plan as written. First, EFS is not to be used for traffic that includes protected health information (PHI), and a Business Associate Agreement (BAA) with the cloud provider creates no exception. Second, a company that has a BAA with Anthropic cannot currently get EFS for its organization on this platform. The first limits which traffic may use EFS, and the second determines whether the organization can have it at all.